Many integrations using the Claude API's beta on-demand compaction never have to study how thinking stays valid. One that doesn't return thinking blocks is unaffected, and so is one that neither keeps recent turns nor runs the summary request in the background. Only the combination of returned thinking blocks, a model with preserved thinking, and one of those two options brings in the topic called compaction and preserved thinking.